**Side-by-Side Reading: A Knowledge Base Entry and Claude's Answer From It**

Anthropic's IT support example grounds Claude in retrieval, meaning a fixed set of information that its answers draw on. The entries are written straight into the user message, wrapped in `<kb>` tags and preceded by "Here are entries from your knowledge base:". The assistant's role and the response format are in that same message. The second entry reads:

```text
<entry>
  <id>2</id>
  <title>Connect to VPN</title>
  <content>1. Install GlobalProtect from software center
2. Open GlobalProtect, enter "vpn.ourcompany.com"
3. Use AD credentials to log in</content>
</entry>
```

The table sets each step beside what Claude wrote in the example's reply to a question about working from home.

| Entry step | Steps in Claude's answer |
|---|---|
| 1 | "First, install the GlobalProtect VPN client. You can find this in our software center." |
| 2 | "Once installed, open the GlobalProtect application." and "In the server field, enter "vpn.ourcompany.com"." |
| 3 | "Use your Active Directory (AD) credentials to log in - the same username and password you use for your email." |

Three steps became four because the entry's second step was split in two. The wording grew longer and warmer, and "AD" was spelled out. The product name and the server address came through unchanged. The grounded answer in this example was a rewrite of the entry rather than a verbatim copy.

The `<id>` and `<title>` fields served a separate purpose: they gave Claude a label to cite. The reply joined them with a colon as `<kb_entry>2: Connect to VPN</kb_entry>`, and the password answer in the same reply was marked `<kb_entry>1: Reset Active Directory password</kb_entry>`.